Whether a piece of Claude Enterprise content is encrypted with the organization's own key depends on when it was stored. The dividing line is the point at which the Owner or Primary Owner connects the key: the key encrypts only content stored afterward, and earlier content falls outside it. This timing rule is a condition of customer-managed encryption keys (CMEK), the feature covering certain new Claude data at rest, such as chats, projects, and files.